A moving company holds two accounts with a fleet-tracking vendor, one for trucks and one for vans. Its Java developer sees that both credentials return an identical issuer URL and asks how the vendor could know which account an agent means.

With workload authorization grants (WAG, in beta in Claude Managed Agents), the issuer identifies the organization and is the same for all of its accounts. The `aud_tenant` field on the `wag` credential names the account. It stands for "audience tenant": the audience is the authorization server receiving the grant, and the tenant is the company's account there.

```json
"auth": {
  "type": "wag",
  "mcp_server_url": "https://mcp.example.com/mcp",
  "aud_tenant": "acme-prod"
}
```

Java and PHP spell it `audTenant`; C# and Go use `AudTenant`. The value allows up to 256 printable ASCII characters, without spaces.